Physician burnout is the problem at the center of one of the four case studies that Anthropic features on its Claude healthcare solutions page. As Anthropic summarizes it, the organization in question uses Claude to address burnout and has built an AI platform that helps its physicians focus on caring for patients. The organization behind that platform is Banner Health.